It is early morning and a product manager sits down with coffee, unsure where to begin. Something probably needs her reply, she has forgotten which meetings are on today, and she suspects an engineer still owes her an estimate.

With the Unpaid Intern plugin from the Claude marketplace added, she can type one command:

```
/briefing
```

The plugin's listing describes `/briefing` as covering the day in four parts: what needs you, the calendar, what you are waiting on, and prep for tomorrow. Each part matches one of her worries. The items needing her attention come up, the day's meetings appear, and the estimate she is owed belongs under what she is waiting on. The fourth part reaches past today, covering what to prepare for the following day.